**Tier 3 manual entry in `reg-feed-watcher`**

Tier 3, manual entry, is the path the `reg-feed-watcher` skill in anthropics/claude-for-legal uses when a user pastes regulatory text or a summary instead of invoking a scheduled feed check. The pasted content is treated as a single item and goes straight to Step 2, where items are classified by materiality tier. Its source is recorded as "manual entry", and no feed pull is required. The skill states that this path works regardless of subscription status.